A release engineer drives Claude Code from a nightly script in SDK mode. To make sure the process ends after its work is done, she wrapped it in a shell loop that sleeps for a guessed interval and then kills it.

Claude Code has an environment variable for this, `CLAUDE_CODE_EXIT_AFTER_STOP_DELAY`. It sets how long Claude Code waits after the query loop becomes idle before exiting automatically, and it is useful for automated workflows and scripts using SDK mode. The value is in milliseconds, so a five-second wait is written as `5000`:

```bash
export CLAUDE_CODE_EXIT_AFTER_STOP_DELAY=5000
```

She places the export ahead of the line that starts Claude Code and removes her kill loop. The wait is counted from the moment the query loop goes idle, not from launch.